**An update that looks the same every week**

An executive leading a merger complains that each Monday's legal update reads like the last one. The totals barely move, and he can't tell whether anything happened.

For recurring briefs, the deal-team-summary skill in the corporate-legal plugin (Anthropic's anthropics/claude-for-legal repository) tells Claude to lead with deltas, meaning what changed since the previous brief. A brief counts as recurring according to the cadence in `~/.claude/plugins/config/claude-for-legal/corporate-legal/CLAUDE.md`. Four kinds of change come first:

- New findings since the last brief
- Findings upgraded or downgraded in severity
- Findings resolved, for example consent obtained or an issue clarified away
- Coverage movement

The skill's reasoning is that deal leads care more about movement than state. Using yellow-rated findings as its example, it says "Still 12 yellows" is less useful than "2 new yellows, 3 resolved."